Before adding anything to his team's setup, an IT administrator at a publishing house likes to know exactly what it can call. A colleague has asked him to connect the company's shared workspace to Claude, and he wants an inventory of the operations involved and a quick way to recognize them.

The Notion connector's page in the Claude marketplace gives him that inventory. It lists 24 tools, and every one of them is named with the prefix "notion-", which makes them easy to spot. Three examples are notion-search, notion-fetch and notion-memory-search. The rest of the list names tools for pages, comments, databases, data sources, views, meeting notes and skills, such as notion-create-pages, notion-create-comment, notion-create-view and notion-upload-skill. He can go through the full list on the marketplace page before adding the connector.